A kitesurfing school's assistant offers Claude a weather lookup. Its Rust code handles exactly one lookup per question, and the developer is unsure how to keep going, or in which order to send things back.

The tool use example for the Anthropic Rust SDK (beta) loops until Claude is done. `params` is declared with `let mut`, and so is the reply:

```rust
let mut reply = client.messages().create(&params).await?;
while reply.stop_reason == Some(StopReason::ToolUse) {
    let results = reply
        .tool_uses()
        .map(|call| {
            let GetWeather { city } = call.parse_input()?;
            Ok(call.result(format!("It's sunny in {city}")))
        })
        .collect::<anthropic::Result<Vec<_>>>()?;
    params = params
        .add_message(reply)
        .add_message(MessageParam::user(results));
    reply = client.messages().create(&params).await?;
}
```

`GetWeather` is the tool's input struct, with a `city` field. Every round appends Claude's reply first and then the tool results, wrapped as a user message. Both variables are reassigned each time, which is why they are mutable.